**Telling advisor activity apart on a Managed Agents primary stream**

If a Claude Managed Agents (beta) session has an advisor, its consultations surface through the ordinary thread events, so event type alone doesn't separate them from subagent activity. The distinguishing mark is the name. Check `agent_name` when handling thread lifecycle events, and check `from_agent_name` when handling the delivered advice. In both fields, an advisor consultation shows the reserved value `anthropic.advisor`.